When the request-building code is the only evidence about an application's Claude API spend, a cost review should state no specific savings figures. Without reports, logged usage or even a bill total, the review can still order its cost levers by rough size. One option is an order-of-magnitude band for each lever. The other is to sort them as "largest / medium / small", a format called relative buckets.